"Being the human in the loop" is Lesson 5 of AI Fluency for Students, a course on Claude Academy. The lesson has two subjects. One is the meaning of the phrase in its title, which describes the person who steers an AI interaction and keeps control of its decisions. The other is how a student can develop a personal commitment to using AI responsibly.